Vending machines go offline, and the restocking assistant's telemetry function then raises a connection error. Its "mark as refilled" function has the opposite habit and returns an empty string. The developer wants Claude to hear about both outcomes.

In the Claude Managed Agents reference custom tool loop for Python (beta namespace, Python 3.11+, `anthropic` 2.19.0+), a custom tool's exception is caught and turned into a result for the agent:

```python
is_error = False
try:
    text = await call_tool(call.name, call.input)
except Exception as error:
    text, is_error = f"Tool failed: {error}", True
await send(
    {
        "type": "user.custom_tool_result",
        "custom_tool_use_id": call.id,
        "content": [{"type": "text", "text": text or "(no output)"}],
        "is_error": is_error,
    }
)
```

`call_tool` is the developer's async dispatcher, and `send` posts the event with `sessions.events.send`. The offline machine yields `Tool failed: ...` with `is_error` True. The silent function yields `(no output)`, so the text block is never empty.